A pre-registered falsifier is a stopping condition written down before a prompt-cleanup round in an eval-driven cost-reduction search for a Claude-powered app. It names a cost bar and states that if the cleaned prompt does not come in under that bar, the prompt lever is exhausted and the result should say so. With it in place, a round that wins nothing closes the lever with a recorded finding, and no further edits are spent on the same dead end.